A software engineer building a chart-review tool is stuck on one sentence: "mother denied prior MI". It is a negation, it refers to the past, and it concerns a relative. If his tool allows one status per finding, he has to write a rule deciding which of those wins.

The clinical-note-extract skill, in the healthcare plugin of Anthropic's anthropics/healthcare repository, avoids that choice. It records assertion on three independent axes: `presence`, `temporality` and `experiencer`. Because each axis is set on its own, the scheme needs no precedence rule and loses no information. The skill's assertion-classes reference codes this exact sentence as:

```
{presence: absent, temporality: historical, experiencer: family_member}
```

The denial sets `presence`, the word "prior" sets `temporality`, and the mother sets `experiencer`, so all three facts stay in the record.